**Q: On WSL, I've learned that when a Claude Code background session hangs at `opening… · esc to cancel`, it just stays there forever. Is there still no way out?**

That described versions before Claude Code v2.1.247 on Linux and WSL, when the session's terminal host process had died. Opening the session showed `opening… · esc to cancel` indefinitely, and `claude attach <id>` waited without reporting an error.

Version 2.1.247 made such a session fail within seconds with the reason. An open that produces no output ends after about ten seconds with a restart offer, and `Enter` on the row in agent view (`claude agents`, research preview) restarts the session with its conversation. From the shell, this command reports the cause and exits:

```bash
claude attach <id>
```